Re-adding a member to a Claude Team or Enterprise organization restores that member's previous chats, projects and skills. Two conditions apply: the member is added back to the same organization they were removed from, and the same email address is used. Removal by itself doesn't delete the account or data, whereas permanent deletion through Anthropic Support can't be undone.